# Troubleshooting Guide: A Zoom Video SDK Web Screen Share Fails, Stops or Needs Different Settings

The checks below come from the screen-share guide and its `ScreenShareManager` example in the partner-built Zoom plugin, part of Anthropic's knowledge-work-plugins repository. Here `stream` is the media stream of the Zoom Video SDK for Web.

**Has the host disabled sharing?** The example calls `stream.getSharePrivilege()` before it starts. If the value is 0, it throws "Sharing not allowed - host has disabled it".

**Has the host locked sharing?** The next check is `stream.isShareLocked()`. A true result produces the error "Sharing is locked by host".

**Did `startShareScreen` itself throw?** Inspect the error object. When its `type` is `'INVALID_OPERATION'` and its `reason` includes `'extension'`, the example concludes that a Chrome extension is required, a case that it marks as applying to legacy browsers. The install link is in `error.extensionUrl`.

```javascript
if (error.type === 'INVALID_OPERATION' && error.reason?.includes('extension')) {
  console.log('Install extension from:', error.extensionUrl);
}
```

**Did the share end without the user stopping it?** Listen for `passively-stop-share`, which the SDK emits when the local user is forced to stop. The reason arrives as the payload. `ScreenShareManager` responds by resetting its `isSharing` flag to false.

**Did the share start but need other settings?** Review the second argument of `startShareScreen`, which is an options object. System or tab audio is shared with `audio: true`. Video content is handled by `optimizedForSharedVideo: true`. The `displaySurface` option accepts one of `'monitor'`, `'window'` or `'browser'`.